**We switched from summarizing history ourselves to server-side compaction on the Claude API. Do we carry over our "what to preserve" prompt for Claude Fable 5.1?**

You don't need it for that purpose. Compaction replaces a long conversation with a summary so that work can continue, and Claude Fable 5.1 responds well to being told explicitly what that summary must retain. Server-side compaction already gives the model that direction. The explicit summarization instruction that Anthropic recommends, the one that lists problems, options, decisions, current status, open items and exact details, is meant for developers whose own client code compacts the conversation. If some other service of yours still writes its own summaries on the client, use the instruction there.